# Five mistaken beliefs about sign-up from a Claude connector

Sign-up from a connector lets new users create an account with a developer's application while they add its connector in Claude. These beliefs about it are wrong.

**"Any listed connector can offer it."** A Community listing doesn't qualify. The connector must be remote, and its listing must be Verified, published, and limited to one server address.

**"Optional authentication is close enough."** The listing's **Authentication requirement** has to be set to **Always required**.

**"A short setup form in Claude does no harm."** No form may appear in Claude before the connector connects. Asking the person to pick a region, or to type a server URL into a field, rules the connector out.

**"The connector is tidier with an OAuth app of its own."** An OAuth app in the Claude Console gives each person an identifier called `sub`, and another app gives the same person a different one. With one app for the product and another for the connector, a single customer can end up holding two accounts. The two should share one app. Where the product already supports signing in with Claude, that app is the one to use, and this holds even for a developer who keeps a separate app for Linked billing.

**"The interface is final."** Signing in with Claude is a Beta Service, meaning prerelease software. Its endpoints, parameters and behavior can change while the beta lasts, and it might not be suitable for production use. Anthropic provides it under the developer's agreement with Anthropic, such as the Commercial Terms of Service, together with the Service Specific Terms.